**2.5x the speed for 2x the rate**

A speed of 2.5x for 2x the standard rate was the pricing that Claude Code 2.1.154 announced for fast mode on Opus 4.8, described as a fraction of the earlier cost. For the older Opus 4.6, the instructions became a two-step sequence: run `/model claude-opus-4-6[1m]`, then `/fast on`. Those steps accompanied the deprecation of an environment variable due to be removed on 06/01, named `CLAUDE_CODE_OPUS_4_6_FAST_MODE_OVERRIDE`.